**`cleanupPeriodDays` and `desktopSessionCleanupPeriodDays` for SSH and WSL transcripts**

`cleanupPeriodDays` and `desktopSessionCleanupPeriodDays` are Claude Code settings that give Claude Code's own transcripts an age limit, including the transcripts of SSH and WSL Code sessions from Claude Desktop on third-party (3P). Set `cleanupPeriodDays` in Claude Code managed settings, or set `desktopSessionCleanupPeriodDays` in Claude Code's user or managed settings. Make the change on each SSH host and in each WSL distribution. New managed settings can replace Claude Desktop's policy, including the sandbox, so follow the documented procedure for adding a key to Claude Code managed settings.